**Where do I configure one workspace or channel in Claude Tag?**

*Can't find the per-channel settings. Where are they, and who's allowed to edit them?*

Go to the Claude Tag admin settings at `claude.ai/admin-settings/claude-tag` and open the **Channels** tab under **Claude's access**. All of Slack, each workspace, and each channel have their own pages, and you open them from that tab. On those pages an Owner or a Claude Tag admin adds bundles, connectors, plugins, and instructions. A bundle is a named set of connectors, repositories, allowed domains, plugins, and instructions for one kind of work. A Claude Tag admin is a member whose custom role includes the **Claude Tag Admin** permission, which is available on the Enterprise plan.